A workplace manager needs to know how each of his company's offices is used before making decisions about space. A one-time question like that would sit at the bottom of any developer's list. Anthropic's case study of Jamf describes a peer who answered such a question herself. Jamf's Facilities Director used Claude to create a dashboard that revealed office patterns at each company location, which provided context for data-driven facilities decisions. She built it on her own, with no technical assistance. The case study calls it the kind of one-off analytical tool that would never have cleared an engineering backlog. Melissa Dunham, Senior Director of Information Technology at Jamf, put it this way: "Bespoke dashboard building for a specific question was impossible before."